Tools, one of the three core primitives of an MCP (Model Context Protocol) server, are functions controlled entirely by the model. Claude decides when a tool gets called, and the result goes straight to Claude, which uses it to accomplish the task at hand. For this reason tools are described as model-controlled, in contrast to app-controlled resources and user-controlled prompts.